Moving a bulk workload from one Claude model to another does not cost a developer access to asynchronous processing. A pipeline that writes article summaries with `claude-opus-4-8` can still submit its requests in groups after a change to `claude-opus-5-5` or `claude-fable-5-2`. The reason is that batch processing is offered on all Claude models, with none excluded, through the Message Batches API.